The save went through without complaint, so the admin of a hotel concierge chatbot assumed all was well. Later she found no conversation records in the second S3 bucket that she had picked for them.

A successful save doesn't prove delivery here. In Enterprise Frontier Safeguards (EFS, in beta) on Claude Platform, a workspace's Data retention page has two storage settings: **Sealed Safety Data storage** and **Safety Case and Transcript storage**. When they name different buckets, the one chosen for Transcripts and Safety Cases might not receive them, even though the save succeeded. Select the same customer-owned bucket under both.

Saving does trigger one check: Anthropic verifies that the bucket is set up for Transcripts and Safety Cases. If Anthropic refuses the bucket, the entire save stops, not just that one setting.